The `win-loss-review` skill belongs to the "Pipeline and forecast" group of the sales plugin in Anthropic's knowledge-work-plugins GitHub repository. It looks for patterns in recently closed deals and reports three things: where deals are lost, which objections are common, and what wins. Like the plugin's other skills, it runs when a request matches it or when it is called directly by name.